**stdio, sse and http Compared in `scripts/evaluation.py`**

The evaluation script in Anthropic's mcp-builder skill tests an MCP server, a provider of tools for a language model, against an XML file of questions and answers. It supports three transport types, meaning three ways of communicating with the server, and `-t` selects one. They differ in who starts the server and in which flags describe it.

| | stdio | sse | http |
|---|---|---|---|
| Kind of server | Local | Server-Sent Events | Streamable HTTP |
| Who starts it | The script | You, beforehand | You, beforehand |
| Flags | `-c`, `-a`, `-e` | `-u`, `-H` | `-u`, `-H` |

With stdio, the script both launches and manages the server process, so the server must not be run by hand. The flag `-c` names the command that runs the server, `-a` supplies its arguments, and repeated `-e KEY=VALUE` flags, such as `-e DEBUG=true`, set environment variables.

```bash
python scripts/evaluation.py \
  -t stdio \
  -c python \
  -a my_mcp_server.py \
  evaluation.xml
```

With sse and http, the responsibility is reversed. The server has to be started separately before the evaluation, and the script connects to it at the URL given by `-u`. Each `-H` adds one HTTP header, and the flag is repeated when more are needed. The URL and token below are placeholders.

```bash
python scripts/evaluation.py \
  -t sse \
  -u https://example.com/mcp \
  -H "Authorization: Bearer token123" \
  -H "X-Custom-Header: value" \
  evaluation.xml
```

A Streamable HTTP server uses the same pattern with `-t http` in place of `-t sse`.